**Q: I'm planning one widget for my MCP server with a picker, a chart and some settings all in a single iframe. That's how MCP apps are meant to be built, isn't it?**

The `build-mcp-app` skill in the `mcp-server-dev` plugin advises the opposite. A widget is an interactive component that an MCP app shows inline in the chat, and the skill says to keep widgets small and single-purpose. In its words: "A picker picks. A chart displays."

It tells builders not to put a whole sub-app inside the iframe and to split it into multiple tools with focused widgets. Applied to your plan, the picker and the chart would each get a tool of their own, with a widget that does that one job.